**Does Anthropic mint the workload's identity token in Workload Identity Federation? I figured I'd request one from the Claude Console and hand it to my service.**

No, the identity token comes from your side. With Workload Identity Federation (WIF), a workload authenticates to the Claude API using a short-lived identity token that your own identity provider issues. What you configure at Anthropic is trust in that provider: a federation issuer that represents it, a federation rule that matches the workload, and an Anthropic service account.

Take SPIRE, the open-source reference implementation of the SPIFFE workload identity standard. It issues the workload a signed JWT called a JWT-SVID, the workload presents that to Anthropic's token-exchange endpoint, and a successful exchange returns an `access_token` beginning with `sk-ant-oat01-`.